**Finance wants to know why our Claude API spend would jump just before we move to a cheaper configuration. What do I tell them?**

The jump comes from the shadow-run, the stage in which the winning configuration is run on live traffic before it replaces the current one. Production spend roughly doubles for as long as it lasts, so it needs its own approval, separate from the budget that covered your eval runs.

It sits in the middle of a sequence. First you decide locally, on eval evidence, which changes to keep or revert. Next the winning configuration is shadow-run on live traffic. Cutover follows, and the eval stays running afterwards instead of being retired on launch day.